**Why a session request has no top-level `model`**

Looking for a place to put a model name in a CreateSession body turns up nothing at the top level. In the Claude Managed Agents beta (`managed-agents-2026-04-01`), the model is defined on the agent, along with the system prompt, tools, MCP servers and skills. A session picks them all up by reference, through a plain ID or through `{type: "agent", id, version}`:

```json
{
  "agent": "agent_abc123",
  "environment_id": "env_abc123"
}
```

The exception is a third form of the `agent` field, `agent_with_overrides`, which carries session-local values for those five settings.